Requests such as `POST /v1/organizations/telemetry_destinations` and `DELETE /v1/organizations/telemetry_destinations/{destination_id}/workspaces/{workspace_id}` in the Claude Admin API modify OpenTelemetry destinations and the workspaces they cover. Adding, changing, or deleting a destination, or adding or removing one of its workspaces, calls for an access token by default. Even after an admin enables **Allow API keys to perform sensitive actions** in the Claude Console, none of these changes can be made with a Console Admin API key.